The maintainer of a marina's berth-booking script sends hand-written JSON to Claude from a shell job, with no client library involved. Adding a weather lookup has left her unsure what each message should contain. For anyone calling the Claude Messages API without an SDK, or debugging what their code sends, the approach is to read the request and response bodies of the tool loop field by field.

One tool call gives four bodies to inspect. In the first request, check `model`, `max_tokens`, `tools` and `messages`. The first response should show a `tool_use` block, which is Claude's call, and `stop_reason: "tool_use"`. Next, confirm that the second request repeats everything, returns the response's `content` (any `thinking` block included), and carries a `tool_result` whose `tool_use_id` matches the call's `id`. The last response ends the loop with `stop_reason: "end_turn"`.